The morning report defined by the daily-production-report skill in Anthropic's Claude for Manufacturing plugin now lives on a dashboard, with its sequence unchanged. Eleven sections run top to bottom: (1) safety lines and safety-flagged diagnosis records, (2) "Blocked — safety status unknown", (3) freshness banner, (4) today's actions, (5) output against plan, (6) OEE, or overall equipment effectiveness, (7) downtime, (8) priced losses, (9) exceptions, (10) data problems, (11) "Checked, nothing wrong". Together they form the Today panel of the Operations Command Center, produced by the morning-plant-pulse skill.